Every video from a small real estate agency is supposed to share one look, with each agent's name shown near the bottom of the screen, but the owner's latest interview looks plain and unlabelled. He asks whether Claude has any means of handling the visual side.

It does when connected to Riverside, a platform for creating videos and podcasts. The Riverside connector for Claude includes layout, branding and overlay tools:

```
editing_apply_brand
editing_get_brand
editing_apply_smart_layout
editing_get_layout
editing_add_lower_third
editing_add_text_overlay
editing_insert_overlay
editing_get_captions_presets
```

As the names indicate, `editing_get_brand` and `editing_apply_brand` fetch and apply branding, and `editing_get_layout` and `editing_apply_smart_layout` deal with layout. A lower third is a label placed in the lower part of the frame, so `editing_add_lower_third` suits the agent's name. Overlays, elements placed over the picture, have `editing_add_text_overlay` and `editing_insert_overlay`, and `editing_get_captions_presets` retrieves caption presets.